An ex-spouse still listed as beneficiary, a minor named directly without a trust or UTMA wrapper, and an account with no beneficiary where one is expected are all failures of beneficiary match. An account registered individually when the plan calls for a trust is a failure of titling match. Those two tests, applied to every account and position against what the estate plan intends, make up Step 5 of the estate-and-tax-brief skill in Anthropic's Claude for Financial Advisors plugin.